Together, `subject_prefix: "repo:your-org/your-repo:*"` and `"ref": "refs/heads/main"` narrow a GitHub Actions federation rule along two axes. In Workload Identity Federation (WIF), that rule picks which workflow runs can exchange GitHub's token for Claude API access. The prefix shuts out the organization's other repositories. The `ref` entry, placed under `claims`, shuts out pull-request runs and feature branches. If releases come from a different branch, put that branch in `ref` instead of `main`.

```json
"match": {
  "subject_prefix": "repo:your-org/your-repo:*",
  "claims": { "ref": "refs/heads/main" }
}
```